**Q: Do I have to stop a Claude Cowork task before moving from one device to another? I'm worried about breaking it halfway through.**

There's no need to stop it. Start the task on any device, then open the same conversation on another one. From there you can check progress, answer Claude's questions, redirect the work, or collect the finished output. For example, you can ask about a dashboard in the Claude in Chrome side panel and then open that conversation on desktop to work with the downloaded files.

You also don't have to keep checking the conversation. Your phone gets a notification when a Cowork task finishes or needs your input.